**Q: My laptop doesn't have Node.js. I assume I need to install it, plus npm, before the Hostinger Connector plugin will work in Claude Code?**

No, neither is required. The Hostinger Connector plugin connects Claude to Hostinger's remote MCP server, so the server does not run on your computer. The plugin's marketplace listing says it plainly: "There's nothing to install on your machine: no Node.js, no npm, no local server." A laptop without Node.js is therefore not an obstacle. What you do need is to authenticate, either by signing in through your browser with OAuth on first use or by setting a `HOSTINGER_API_TOKEN` from hPanel.